**Tracking progress across many practice cases**

Noticing that the same framework keeps causing trouble requires looking at more than one consulting case. Claude can point out such recurring struggles, and target its feedback accordingly, when it remembers and tracks a learner's level of understanding. That ability comes from Memory in Projects. The setup is to create a Claude Project, named something like "Case Practice", and store all case work in it, which also lets the learner compare cases and watch their progress over time.